A technology journalist drafting a piece on AI partnerships asked what, beyond raw capability, made Slack commit to Anthropic. Anthropic's customer case study on Slack names safety and compliance. It says that Anthropic's commitment to safety and compliance solidified the partnership. The reasoning given is about Slack's customers: Slack's AI solution has to meet the security and data protection needs of all of them, especially large enterprises, and the case study calls those needs paramount. Safety and compliance is one of two technical advantages the case study lists, alongside Claude's extensive context window. In her draft, the journalist credited the claim to Anthropic's own account of the partnership.